"Is this set of connectors attached to our organization-wide Slack values?" is a question to answer in claude.ai. Those values are the Slack defaults, and the set of access is a Claude Tag Bundle. The API call that seems suited to the question can't settle it, since its results cover channels and workspaces only, with types such as `slack_channel` and `slack_workspace`. That call is the Bundle targets list in the Claude Tag API, a beta limited to Claude Enterprise organizations.